We already have an escalation matrix and a jurisdiction list written up. I assume I can hand those to the employment-legal setup instead of retyping everything?

Yes, and that is the intended route. The cold-start-interview skill in the employment-legal plugin of anthropics/claude-for-legal tells Claude to assume that an answer probably exists in writing somewhere, whether it is a company description, playbook, escalation matrix, style guide, handbook, jurisdiction list or matter portfolio. Claude is to prompt for a link or a paste before asking you to type from memory. For anything longer than a sentence, the default ask is "Paste a link or a doc, or give me the short version." The skill regards making people re-type what they have already written as failing an interviewer's first job.